Relative coordinates, meaning Claude's pixel coordinates divided by the resized image's width and height, carry a position independently of any one resolution. Multiply them by the dimensions of the surface you act on, whether that is the image uploaded to the Claude API, a full-resolution scan, or a screen. Screens need one more check: on HiDPI displays, where screenshot pixels differ from logical coordinates, divide the result by the display scale factor as well.